A company website, a supplier's price list or a set of engineering drawings can each serve as the starting point for creating products, variants and bills of materials (BOMs) in an inventory system through Claude. The stated aim is quicker setup. This claim comes from the Claude marketplace listing for Katana Cloud Inventory, the inventory management software for product businesses.